Rafael is wiring up a travel-booking connector so that people can register using their Claude account. He has sketched the redirect to `auth.claude.com`, but one box in his diagram is blank: how does his server prove which product is asking?

The answer is an OAuth app, which signing in with Claude requires. This beta option is for remote connectors with a Verified listing. Rafael creates the app in his Claude Console organization on the Claude API, where he has the Admin role. His server then authenticates as that app in one of two ways: with a client secret or with a signed JWT. In this OpenID Connect sign-in, Anthropic is the OpenID provider and his authorization server is the client. The flow is an authorization code flow with PKCE that ends with a signed ID token.